# Questions a finance team asks about Claude web search charges

The web search tool lets Claude look up current web content during a Messages API request. These answers cover its billing on the Claude API.

**Is search included in the token price?**
No. Searches carry their own charge of $10 USD per 1,000 searches, and standard token costs for search-generated content are added on top.

**Does a search with many results cost more than a search with few?**
The search charge is the same. Every web search counts as a single use, whether it brings back two results or twenty. The token charge is where the amount of content matters, because results count as input tokens.

**When do results count as input tokens?**
In two places. They count while Claude continues searching within the same turn, and they count in later turns of the conversation. A ten-turn chat that searched only in its first turn still has those results among its input tokens afterward.

**Do we pay when a search fails?**
A web search that ends in an error is not billed. Such a failure appears in the response body as a `web_search_tool_result_error` with an `error_code` such as `unavailable`.

**Where can engineers find the numbers for one response?**
The `usage` object of the Messages API response holds both searches and tokens:

```json
{
  "usage": {
    "input_tokens": 105,
    "output_tokens": 6039,
    "cache_read_input_tokens": 7123,
    "cache_creation_input_tokens": 7345,
    "server_tool_use": {
      "web_search_requests": 1
    }
  }
}
```

The search count is `usage.server_tool_use.web_search_requests`, which is 1 here and corresponds to one cent. The four token fields beside it report input, output, cache-read and cache-creation tokens.